"What do I actually own, and how is it spread out?" a retired engineer asks his adviser. He wants a picture he can read at a glance, and he also wants the line-by-line list to check afterward.

Two steps of the client-report skill in Anthropic's anthropics/financial-services repository serve those two requests. The allocation overview shows the current allocation with a visual, either a pie chart or a bar chart. It comes with a table whose columns are asset class, % of portfolio, $ value and benchmark %, which places the portfolio's weights next to the benchmark's.

The holdings detail step then goes down to individual positions. Its table lists security, asset class, shares, price, value, % of portfolio and QTD (quarter-to-date) return. In the finished report, the allocation overview with charts takes one page and the holdings detail takes one or two.